**The summary-indexed chunk record**

A summary-indexed chunk in the Claude Cookbook retrieval augmented generation (RAG) guide of July 2, 2024 is a JSON record with four fields. Three are copied from the original chunk (`chunk_link`, `chunk_heading` and `text`), and the fourth, `summary`, holds the summary Claude generated. The Python code collects the records in a list and writes it out with two-space indentation.

```python
summarized_doc = {
    "chunk_link": doc["chunk_link"],
    "chunk_heading": doc["chunk_heading"],
    "text": doc["text"],
    "summary": summary,
}
summarized_docs.append(summarized_doc)
```

```python
json.dump(summarized_docs, f, indent=2)
```